**The `/draft-offer` command in Anthropic's HR plugin**

Anthropic's GitHub repository `anthropics/knowledge-work-plugins` contains an HR plugin named `human-resources`. It is a people operations plugin designed primarily for Cowork, Anthropic's agentic desktop application, and it also works in Claude Code. One of its slash commands, `/draft-offer`, drafts a complete offer letter for a new hire, including compensation details and terms. The command is defined in `human-resources/skills/draft-offer/SKILL.md`, carries the argument hint `<role and level>`, and is invoked this way:

```
/draft-offer $ARGUMENTS
```

The skill's description names four situations in which it applies. It is meant for the point at which a candidate is ready for an offer, for assembling a total compensation package of base, equity and signing bonus, for writing the text of the letter, and for preparing negotiation guidance for the hiring manager.

To do this work, the command asks the user for six things: the role and title, the level (Junior, Mid, Senior, Staff and so on), the location, the compensation (base salary, equity, and a signing bonus if applicable), the start date, and the hiring manager to whom the new hire will report. A user who lacks some of these details can still begin, because the skill tells Claude to help think them through.

The result follows a Markdown template headed "Offer Letter Draft: [Role] — [Level]". Five sections sit under that heading: Compensation Package, Terms, Benefits Summary, Offer Letter Text, and Notes for Hiring Manager. The letter itself is therefore one part of the draft, alongside the pay breakdown, the terms and the guidance written for the manager.